**Acting on one item left behind by a departed member**

When an Owner of a Claude Team or Enterprise organization already knows which plugin or skill from a former member needs attention, there is no need to start from the Review notice. Such items keep working for recipients after their sharer leaves. The Owner can find the item in Organization settings, on the Inventory tab or the Plugins page depending on the layout, open it, and choose either Stop sharing or Delete.